Public bodies and universities fill in the Enterprise Frontier Safeguards (beta) application differently from companies. A public body, such as a government agency, adds a government web page that names it and may skip the finance figure, majority owner and registration details. A private university adds an accreditation ID and may skip the registration number. A public university adds both an accreditation ID and such a web page, and may skip the finance figure, majority owner and registration number. A separate legal entity, or a government-owned or controlled lab, enterprise or fund, still gives registration details.